**AWS KMS key policy for an EFS customer**

An AWS KMS key created by a platform's customer for Enterprise Frontier Safeguards (EFS) on Claude Platform departs from the standard Claude AWS KMS setup in two ways. The key is not limited to specific workspaces, and the key policy's `StringEquals` block is swapped for this one:

```json
"StringEquals": {
  "kms:EncryptionContext:anthropic:org_uuid": ["<ORGANIZATION_UUID>"],
  "kms:EncryptionContext:anthropic:user_profile_id": ["<USER_PROFILE_ID>"]
}
```

The placeholders take the platform's organization UUID and the customer's user profile ID. Once the key exists, the customer returns its ARN to the platform.